**PubMed literature validation with Claude**

Literature validation is a follow-up step after Claude has analyzed gene expression data. Claude can search PubMed to distinguish findings that are well documented in the literature from those that are novel discoveries, which helps the researcher identify the most promising avenues for further research. A sample request asks Claude to examine extracellular matrix (ECM) and remodeling proteins and to separate well-understood matrix proteins in pediatric liver from ECM components without known functions in developmental or pediatric liver.